**Q: Building a small form in a Claude Code mod. Which props on `Input`, `Select` and `Svg` won't carry over to the VS Code extension?**

Three props are affected. The VS Code extension ignores `autoFocus` on both `Input` and `Select`, `rows` on an `Input`, and `isInteractive` on an `Svg`. These elements are building blocks of the tree a mod's `ui.render` hook returns, and the extension draws each one as if the ignored prop had been left out.

For your form, that means `autoFocus` won't put focus in a field for VS Code users, and a `rows` value won't change how the `Input` is drawn. An `Svg` marked `isInteractive` is treated like one without the prop. A submit `Button` is affected as well, since the extension ignores `autoFocus` and `hotkey` on it.